**The 400 error that doesn't say what moved**

"The block is bound to a different conversation" is the Claude API's 400 error for a thinking block that failed the prefix check, on models with preserved thinking such as `claude-opus-5-6`. The message names what changed where the API can tell, but sometimes it names nothing. In that case, compare the requests yourself. One known cause is a compaction block, which stands in for earlier messages, sent while the messages it summarizes are still in the request.